An error shown on an Anthropic OpenTelemetry destination may be an old one, because later successful deliveries leave the recorded failure in place. To tell whether delivery has worked since, check whether the time of the latest success, `last_success_at`, comes after the time of the failure; if it does, a delivery has gone through since then. The failure's message and time, which only ever update as a pair, are `last_error` and `last_error_at` in the `anthropic_telemetry_destination` data source of Anthropic's Terraform provider.